A business school student writing about how software firms pick an AI supplier wants an example where the deciding factor was something other than output quality. Wedia Group, a European digital asset management company that runs Claude in Amazon Bedrock, offers one.

CTO Olivier Grenet gave the reason: "We partnered with Anthropic because privacy is paramount to us and our clients." By his account, another large language model (LLM) provider told Wedia that images would remain private, but its communication was vague, so Wedia couldn't assure customers that their data was secure. He contrasted that with the choice Wedia made: "With Anthropic and Amazon Bedrock's privacy-centric architecture and transparent approach, we trust there are no data leaks, and can communicate that trust to our clients." These statements are Grenet's own assessment, so the student attributes them to him.